# Troubleshooting: a plugin or plugin skill can't be found in Claude Desktop for Claude for Government

Plugins are packages that add skills, slash commands, sub-agents, hooks, and similar capabilities to Claude. When one seems absent, check the Claude Desktop version first.

**The sidebar has no Plugins item.** Before version 18.57950.0, the sidebar entry is named **Customize**. Open it and select its **Plugins** tab to reach your plugins.

**The page shows none of the administrators' plugins.** Older versions need extra steps:

| Claude Desktop version | What to do |
|---|---|
| Earlier than 19.9903.0 | Select **Discover** on the plugins page |
| Earlier than 18.35363.0 | Also select the **Organization** tab in **Discover** |
| Earlier than 2.2553.0 | Look for **Browse**, the name that **Discover** has on these versions |

**A colleague says the plugin exists, but you haven't received it.** Administrators distribute plugins in two ways. One set to install automatically is installed already. One offered as a choice waits, still available, until you install it yourself, so it may simply need to be added.

**The plugin's skill works in Cowork and Code but not in Chat.** Plugins work in Cowork and in Code. Chat can use skills from your organization's plugins only from Claude Desktop 1.44121.4 onward, so compare your version with that number.

**None of this turns up the plugin.** Ask your organization's owner about any plugin you expect that is still missing.